**Q: In the MongoDB RAG chatbot cookbook, Claude makes the embeddings and searches the database itself, right?**

No, Claude generates the answer, and other components do the embedding and retrieval. The Claude Cookbook tutorial "How to build a RAG system using Claude and MongoDB" (March 2024) handles a query in this order. It accepts the user's query as a string and embeds it with the VoyageAI embedding model. It then runs a vector search on the MongoDB knowledge base with that embedding to fetch relevant context. Finally, it sends both the query and the retrieved context to Claude, specifically `claude-opus-5-5`, which serves as the base model of the RAG (retrieval-augmented generation) system and writes the response.